**I set up a plugin with hooks on my Windows laptop. In an SSH session from Claude Desktop to my Linux server, the hooks never fire. Is the plugin broken?**

Probably not. For an SSH session, Claude Desktop copies your plugin to the remote machine, and during that copy it can leave out the plugin's hooks. Hooks that were left out don't run in SSH sessions. Windows is one case where this happens: Desktop omits the hooks when either your own computer or the remote machine runs Windows, so a Windows laptop is enough to trigger it even with a Linux server. If your organization counts on that hook to block actions, ask your administrator to define the hook on the remote machine.